**The `cited_text` field**

`cited_text` is the field in a Claude API citation that contains the exact text being cited from the supplied document. It appears in `char_location` citations for plain text, `page_location` citations for PDFs and `content_block_location` citations for custom content documents. Its contents do not count toward output tokens. In a citation supporting the claim "the sky is blue", for example, the field holds the document's own sentence:

```json
"cited_text": "The sky is blue."
```